**Does bunq just hand everything over to an AI model and drop conventional code from its workflows?**

No. bunq's Machine Learning Engineering Lead describes a setup in which the two work together. In Anthropic's bunq customer story, the lead says, "From the very beginning, our goal with AI has been simple: make life easy for our users." The lead continues, "To do that at scale, we built agentic workflows where AI works hand-in-hand with code to solve problems." In other words, the European neobank pairs AI with its own code. bunq selected Claude in part because it kept the precision those agentic workflows need.